**Q: Our OAuth server lives on the internal network and we normally reach it by IP. Can I point Claude Tag's authorization server connection at that?**

A: Not at that address. The token endpoint of an authorization server connected to Claude Tag must be reachable from the internet over HTTPS, at an address with a domain name, for example:

```text
https://auth.example.com/oauth2/token
```

Four kinds of host are ruled out: an IP address, a private-network name, an Anthropic-owned host, and a cloud token-exchange host. Your current setup misses on two counts, since the server is reached by IP and is only on the internal network. The token endpoint, where Claude exchanges its identity token for one of your access tokens, needs an internet-reachable HTTPS address with a domain name before you connect it.